**Comparison: Lookup, Status, Monitoring, and Administrative Tools in the Ultipa Plugin**

At claude.com/marketplace/plugins/ultipa, the Claude marketplace lists Ultipa, a plugin for managing Ultipa Cloud instances and running GQL graph queries, algorithms, backups, and metrics from Claude. It takes the form of a Model Context Protocol (MCP) server, which gives Claude named tools to call. Four groups of those tools are compared here.

| Group | Subject | Tools |
|---|---|---|
| Instance lookup | Instances and their options | `list_instances`, `list_deleted_instances`, `get_instance`, `get_instance_credentials`, `list_regions`, `list_instance_sizes`, `get_latest_version` |
| Account and status | The account and its state | `get_account`, `get_enterprise_status`, `get_trial_status`, `get_operations_lock` |
| Monitoring | Metrics and logs | `get_live_metrics`, `get_metrics_history`, `get_instance_logs` |
| Administration | Log level and admin password | `set_log_level`, `reset_admin_password` |

Lookup is the largest of these groups, with seven tools, and it is the only one containing names that start with `list_`. Current and deleted instances have separate listing tools, as do regions and instance sizes.

The account and status group has four tools and the monitoring group has three, and every name in both begins with `get_`. Within monitoring, live metrics and metrics history are distinct tools, and instance logs have their own.

Administration differs from the other three groups in its naming. Its two tools begin with `set_` and `reset_`, and they concern the log level and the admin password.